A meeting notes tool appends transcript segments to a running Claude conversation, one content block per segment. Short updates reuse the earlier text, but after a long agenda item adds dozens of segments at once, reuse disappears.

Claude prompt caching limits how far back it searches. A breakpoint is a block marked with `cache_control`. When the prefix at that block has no cache entry, the system looks at earlier positions, and this lookback window is 20 blocks. For each breakpoint at most 20 positions are tested, and the breakpoint itself is position one, leaving 19 earlier ones.

If the window contains no match, the search ends there, unless the request has another explicit breakpoint, in which case checking resumes from that one. The notes tool can use this: keep a second `cache_control` on the block where the previous request wrote its entry, so a large batch of segments cannot hide it.